**Before I build an orchestrator with a cheaper worker to cut my Claude Fable 5 search costs, is there something simpler to try?**

Try lowering effort, the request setting that trades cost for intelligence. Anthropic tested this on DeepWideSearch, 220 questions across 15 domains that combine many-row collection with multi-hop retrieval, with 3 runs per configuration. Claude Fable 5 at `low` effort matched an orchestrator (a model that delegates work) with a Claude Sonnet 5 worker, at 29% lower cost. The lower setting was faster too: Claude Fable 5 took 4.5 minutes per problem at `low`, compared with 7.9 minutes at its default effort. Measure Claude Fable 5 at `low` on your own searches first, and use that result as the baseline the orchestrator has to beat.